# Export checklist before a permanent project delete

Use this checklist before calling the Compliance API's Delete project endpoint on a project in the new projects experience, the kind whose `is_coordinated` field is `true` and which holds remote sessions instead of chats. It applies to Claude Enterprise organizations. Exports use `read:compliance_user_data`; the delete uses `delete:compliance_user_data` and has no recovery window.

- [ ] **Sessions exported.** Save what you need from the project's sessions. The list can omit some older sessions that the delete is still able to remove.
- [ ] **Attachments exported.** List them, following `next_page` through the `page` parameter until `has_more` is `false`, then fetch the content:

```bash
curl --fail-with-body -sS -G \
  "https://api.anthropic.com/v1/compliance/apps/projects/$PROJECT_ID/attachments" \
  -H "x-api-key: $ANTHROPIC_COMPLIANCE_ACCESS_KEY" \
  -H "anthropic-version: 2026-10-21"
```

- [ ] **The owner's chats exported.** Call List chats with the owner's ID in `user_ids[]` and leave `project_ids[]` out. Two kinds of chats can be affected: chats of an upgraded classic project and chats opened from a Cowork session. They can sit in any project or in none, and the delete response will not identify them.
- [ ] **Cowork-opened chats treated as at risk.** If the owner opened a chat from a Cowork session that the delete removes, that chat can stop taking messages. Plan as though it may not be there afterward.
- [ ] **Scope reconsidered.** If one attachment is the real target, Delete file removes it given the file's current ID, which changes with each save. Export that file first if you need a copy. After success the API stops returning it and the stored content is then erased, though some content can remain.